An eighth-grade history teacher has one class with a wide spread of readers. She wants three versions of tomorrow's lesson, but she doesn't want three groups studying three different things.

Anthropic's `k12-lesson-differentiation` skill, one of the agent skills included with Claude for Teachers, adapts an existing lesson into tiers: below, at and above proficiency level. Its social studies reference addresses her concern in rule R6, "Invisible modifications," which states: "Same essential question / same source context / same core task across levels where pedagogically possible. Only the supports differ."

Under that instruction, Claude is to hold three things steady across her tiers: the question the class investigates, the context of the sources students work with, and the central task. The variation goes into the supports around that task. The rule carries a condition, since it applies where keeping those elements the same is pedagogically possible.